`max_items` is an optional Number argument of `anthropic_beta_bedrock_memory_stores`, the data source that lists memory stores in the Anthropic Terraform provider (public beta). It sets the maximum number of items to fetch. If the argument is left unset, or if its value is 0, the data source fetches all items. This block fetches no more than 10.

```hcl
data "anthropic_beta_bedrock_memory_stores" "example" {
  max_items = 10
}
```